**Sorting four ideas at a sports analytics company**

At a sports analytics company, the engineering manager has four candidates for letting a quick model consult a smarter one: an agent that ports old statistics scripts over many steps, a one-question rules lookup, a dropdown where customers choose their own model, and a forecasting job that needs top-tier reasoning at each turn.

The Claude advisor tool, in beta, lets a faster executor model ask a higher-intelligence advisor model for a plan. It suits long-horizon agentic work, such as coding agents, computer use and multistep research pipelines, where most turns are mechanical and the plan is crucial. The porting agent matches.

The other three are weaker fits. Single-turn Q&A has nothing to plan. A pass-through model picker leaves the cost and quality tradeoff to users already. A workload that requires the advisor model's full capability on every turn is also a poor match.